**Q: We issue our own server cert, so the tunnel host holds nothing sensitive, right? It's a Claude Enterprise MCP tunnel running on Docker Compose.**

It still holds secrets. With your own server certificate, the certificate authority (CA) key stays out of the deployment, but `data/` contains the TLS key and the connect token under every option. With the setup token option or your own CA, the CA key is in `data/` as well.

Whichever option you picked, cover that directory with your file-permission controls and your encryption-at-rest controls. Also treat anyone who has access to Docker on that host as having root access, and decide who gets it on that basis.